**Doing nothing before January 21, 2027: which sessions get server skills?**

Terminal sessions, VS Code sessions, and local Desktop app sessions on Claude Code v2.1.347 or later start offering skills from plugin servers and other non-connector Model Context Protocol (MCP) servers at the January 21, 2027 Team and Enterprise default change for `/login` members, when one key has no value. A value of `true` keeps them off, and delivering it by MDM policy or a managed settings file blocks the same skills for API keys and other sign-ins as well. That key is `disableDirectMcpSkills`.